Knowing a request's input size beforehand helps with cost planning and with staying inside rate limits, but on Claude Platform it depends on which API is in use. Messages API requests can be measured ahead of time, which yields an estimate that might differ by a small amount from the tokens actually used. This feature is token counting, and it is a Messages API capability. The API that does not offer it is Managed Agents.